# Why MCP Hosts Need a Strategy for Tools at Scale

A Model Context Protocol (MCP) host is an application, such as an agent, that connects to MCP servers and makes their tools available to a language model. The simplest way to build one is to gather the tool definitions from every connected server and hand them all to the model when a conversation begins. With only a handful of tools, this is perfectly reasonable. With dozens of servers exposing hundreds of tools, the definitions can fill most of the context window before the model has read a word of the user's message.

Three costs grow as a host accumulates hundreds or thousands of tools and keeps loading them upfront: tokens are wasted, latency rises, and model performance degrades. A second habit makes matters worse, namely routing large intermediate results through the model between sequential tool calls.

MCP's client best practices answer with two patterns. **Progressive discovery** governs *when* tool definitions enter the context. **Programmatic tool calling** governs *how* tools are invoked.

Progressive discovery separates fetching from injecting. The host still calls `tools/list` to retrieve definitions in the usual way, but it holds them back instead of placing them in the model's context. The model receives a lightweight meta-tool named `search_tools`, a tool whose job is finding other tools, and full definitions are added to the context only when they are needed.

An illustrative comparison shows the size of the gap. Loading everything at the start spends about 150,000 tokens on definitions alone, whereas progressive discovery spends about 2,000 tokens because it loads only what the task requires.